An on-call engineer at a parking app company needs a runbook entry for taking a flagged billing-inquiry agent out of service, repairing it, and putting it back. In Claude Managed Agents, pausing covers this, and the sequence for an agent that risk detection flagged is short:

1. On the page with the agent's findings, click **Pause agent** and confirm.
2. Apply the fix, and update the agent's existing sessions, which keep the tools that they started with.
3. Click **Resume**, then confirm with **Resume agent**.

He puts a warning above step 1. The pause stops all running sessions, blocks new ones, and ends the sandboxes of all the agent's sessions. Resuming doesn't restore those sandboxes.